Minutes before a first test run, a developer at a marathon-timing company rereads the task: combine last year's results file with live data from a chip-timing vendor and "make a nice summary." Tools and tokens are in place, but three questions remain open.

A Claude Managed Agents job should pass these checks before it runs:

- **Reach.** Every external host must be reachable under the environment's networking choice. With `limited`, the vendor's host belongs in `allowed_hosts`.
- **Inputs.** Every file, repo or dataset the job references must be mounted. The results file is uploaded through the Files API and attached read-only as `{type: "file", file_id, mount_path}`.
- **Finish line.** "Done" must be checkable. "A nice summary" becomes a rubric criterion such as "a CSV with a finish time per runner," sent with `user.define_outcome`.

Any gap gets resolved before the session starts.